The cold-start-interview skill of Anthropic's regulatory-legal plugin (claude-for-legal repository) covers practices that fit none of its standard categories. Its examples include international arbitration, public international law, amicus-only, academic consulting, pro bono panel, tribal court, military justice and maritime. In that case it tells Claude to invite a description in the user's own words and build the practice profile from it. Claude then flags which template fields were filled, which were adapted, and which were left empty because they don't apply.